The Xero plugin is listed in the Claude marketplace with the tagline "Access your Xero financials from any conversation." Once it is added to Claude, a user can check figures held in Xero directly from a Claude conversation. The listing names P&L (profit and loss), cash position, outstanding invoices and top customers as examples of what can be checked, and adds "and more" to that list.